**Q: We're still on Claude Opus 5.5. If we test for history edits there and it passes, are we ready for Claude Opus 5.6?**

Not fully. The tool for this is the prefix check test, which finds edits you missed. The prefix check is the API's verification that the `system` prompt, `tools`, and messages before a returned `thinking` block are unchanged, and on Claude Opus 5.6 a failing Messages API request gets a 400 error by default.

You can begin testing on Claude Opus 5.5, but that run has two gaps. It doesn't cover progress updates (the `thinking` blocks holding text between tool calls), and it doesn't cover MCP tool lists. Run the test on Claude Opus 5.6 itself to complete the check.